**The go-to-market connection in Claude Tag**

A go-to-market connection in Claude Tag links a Slack channel to a CRM such as HubSpot or Salesforce. It lets Claude read CRM records, including contacts, leads and deals, when someone tags `@Claude` in that channel. Marketing teams use it where lead numbers get discussed, so that a question about a campaign's leads is answered from the records themselves. When a channel lacks this connection, an admin can add it, and `@Claude what can you access from this channel?` shows whether it is present.